User profile fields on Claude Platform include nothing that records whether the end customer has linked the profile to their Anthropic organization in the Verification Portal. Retrieving the profile therefore can't confirm a link, and Anthropic doesn't notify the platform when one is made. The end customer has a view of it, though: the linked user profile is listed under **Linked accounts** in the portal at `portal.anthropic.com`.